What is Claude Sheets, and when did it come out?

Claude Sheets is a spreadsheet capability in Claude that Anthropic announced as available in beta on November 10, 2026. It belongs to the Artifacts feature in Claude. A user describes the spreadsheet they want in a prompt, Claude builds it with tabs and formulas, and then the user, their team and Claude can edit it together. The beta label applied to that November 10, 2026 release, when Anthropic also described the spreadsheet functions as simple for now.